**We run Infor M3. I expect the NCR skill can trace a bad lot straight to the deliveries it went out on. Correct?**

Not from the delivery lines. The ncr-writeup skill in Anthropic's Claude for Manufacturing plugin notes that Infor M3 delivery lines carry no lot. When the skill locates shipped parts for a nonconformance report (NCR), it reads ERP shipment records through the connector, and on Infor M3 those lines give only candidate shipments, matched by part and date. Each candidate counts as unverified until it is confirmed. The consolidated workbook cannot fill the gap, because it never carries shipments.